A backend developer building a fitness coaching app gives each customer a separate container for the agent's notes. He needs to label each one with its owner, and he hopes to search the full list by that label later.

A memory store's `metadata` handles the labeling. As documented for the `anthropic_beta_memory_store` data source in the Anthropic Terraform provider, it is a map of strings holding key-value pairs for the owner's own use, such as the end user that the store belongs to. A store has at most 16 pairs. Keys are 1 to 64 characters long, and values are at most 512 characters.

The search he hoped for isn't available, because lists can't be filtered by metadata. The data source retrieves a store by its `memstore_...` ID and returns `metadata` as a read-only attribute, where he can read the owner label for that store.